Five routes to a shorter Claude API task follow from the approximate equation task time = calls × time to first token + output tokens ÷ output speed + everything else:

1. Fewer calls.
2. A shorter time to first token, the delay before a response starts.
3. Fewer output tokens, counting thinking whether or not it is displayed.
4. Faster output.
5. Less time outside the model.

Each one changes a single quantity in the equation.